A screenwriting tool uses server-side `fallbacks` on the Claude API. Midway through a script session a backup model took over one reply, and the developer wants that same model to write the rest of the session.

The session runs on a message thread, the Messages API beta (header `message-threads-2026-08-12`) that holds the conversation server-side. Because a thread keeps one model, switching models means opening a new thread. The steps are:

1. Find the `fallback_message` entry in the response's `usage.iterations` and read the model it names.
2. Send the full conversation in a new request with `"thread": {"type": "create"}`, setting `model` to that model.
3. Leave `fallbacks` off that request.

Later continue requests leave `fallbacks` off too, since adding it partway through a thread returns a 400 `thread_fingerprint_mismatch`.